**Q: I'd like my Claude Managed Agent to work on code from a GitHub repo. How do I get the repo into its session using Go?**

Mount it as a session resource, meaning an entry in the `Resources` slice passed to `client.Beta.Sessions.New` (beta namespace). The `OfGitHubRepository` variant describes the repository:

```go
session, err := client.Beta.Sessions.New(ctx, anthropic.BetaSessionNewParams{
    Agent:         anthropic.BetaSessionNewParamsAgentUnion{OfString: anthropic.String(agent.ID)},
    EnvironmentID: environment.ID,
    Resources: []anthropic.BetaSessionNewParamsResourceUnion{
        {
            OfGitHubRepository: &anthropic.BetaManagedAgentsGitHubRepositoryResourceParams{
                URL:                "https://github.com/org/repo",
                MountPath:          anthropic.String("/workspace/repo"),
                AuthorizationToken: "ghp_your_github_token",
            },
        },
    },
})
```

`URL` identifies the repository, `MountPath` sets where it is mounted, and `AuthorizationToken` is your GitHub token. `URL` and `AuthorizationToken` are plain strings, while `MountPath` is wrapped in `anthropic.String`. The agent and environment must already exist.